**Does the hillclimb harness check treat deliberate edits differently from slip-ups?**

*My guess was that a change suggested by the analyzer would be waved through, since the loop itself asked for it.*

Both are handled identically. The harness-integrity gate in `/claude-api hillclimb` compares a hash of the listed harness files with the last approved hash, so what matters is that a file differs. A stray accidental edit changes the hash, and so does an edit applied from a proposal by the analyzer, the loop's one subagent. In either case the next eval run halts with exit code 2 and waits until you have seen the diff and approved it. Files absent from `_state.json.harness_paths` fall outside this check, apart from the runner itself and its lockfiles.